**Rewriting a tool call's parameters from a Claude Code hook**

A `PreToolUse` hook in Claude Code can change what a tool receives before it runs. The rewrite is a full replacement rather than a merge: a hook that alters only `limit` on a Read call still returns `file_path`. Claude Code checks its permission rules against the rewritten version. An `"allow"` decision auto-approves the new input, `"ask"` displays it for confirmation, and `"defer"` discards it. Leaving out `permissionDecision` lets auto mode deny the changed call, and an `ExitPlanMode` plan with a `planFilePath` is edited through its file. The field for this is `updatedInput`.